Leo, an identity engineer at a state licensing board, knows that his agency's login service sends first and last names under in-house labels such as `fname` and `surname`. He needs Claude for Government to recognize them without the agency renaming its own fields.

The **Attribute mapping** panel is meant for this. It sits in both the OIDC and SAML sections of the single sign-on settings, and a tenant administrator opens it when the email, first-name, or last-name fields arrive under names other than the defaults. With OIDC, Claude for Government expects the standard `email`, `given_name`, and `family_name` claims. With SAML, the email default covers the common attribute names, and the name defaults are `firstName` and `lastName`. Leo's labels match neither set, so he uses the panel to map them.